**`O(subagents × servers)` list calls**

`O(subagents × servers)` is the number of `tools/list` calls that SEP-2567 (created 2026-03-11) attributes to a subagent-spawning host under Model Context Protocol (MCP) sessions. Every subagent has to fetch the tool list from every server, every time, even if nothing changed since the orchestrator first connected. The call cannot be skipped, because the client cannot know in advance which servers are session-scoped. With many short-lived subagents, this overhead can exceed the protocol traffic of the actual tool calls.